`api_key_id` on Claude Code usage varies with how the member signed in with their Claude Console account. In Claude's Usage and Cost Analytics API (beta), the field holds a key's ID if Claude Code created an API key at sign-in; that key lives in the Claude Code workspace. After a sign-in without an API key, the field is `null`. The `actor` dimension, which says who a request is attributed to, doesn't vary: it is the member in both cases.